**Q: How do I find out which permissions the Zoom MCP server supports, and what are they at the moment?**

Permissions here are OAuth scopes, and Zoom's hosted Model Context Protocol (MCP) surfaces advertise the scopes they support through OAuth protected-resource metadata. The zoom-mcp skill in the Zoom plugin for Claude reports that the Zoom MCP metadata currently exposes seven scopes:

- `ai_companion:read:search`
- `meeting:read:assets`
- `meeting:read:search`
- `cloud_recording:read:content`
- `cloud_recording:read:list_user_recordings`
- `docs:write:import`
- `docs:read:export`

That is one AI Companion scope, two meeting scopes, two cloud recording scopes and two docs scopes. The list applies to the Zoom MCP surface; Whiteboard MCP advertises its own set of scopes.